To report a validated vulnerability in Anthropic's plugin for financial advisors, a researcher uses the HackerOne submission form, because HackerOne is where Anthropic manages its security program. A researcher who wants to read the program guidelines finds them at hackerone.com/anthropic, the Anthropic HackerOne page. Both directions come from the security policy of Claude for Financial Advisors, published in the GitHub repository anthropics/claude-for-financial-advisors.